# Decision Guide: Claude Fable Models and Existing Data Terms

Claude Fable 5.2, Claude Fable 5.1 and Claude Fable 5 are generally available through the Claude applications, Claude Platform, Amazon Bedrock, Google Cloud Agent Platform and Microsoft Foundry. All three are also Covered Models, Anthropic's term for models designated for extra safeguards. These questions show how that status interacts with terms already in place.

**Is the model a Covered Model?**
If it is not, nothing changes. Undesignated Claude models stay under your existing agreement and configured retention settings.

**Does your organization use zero data retention (ZDR)?**
The standard Covered Model policy sets a 30-day minimum retention period. ZDR is therefore unavailable in workspaces, Claude Enterprise organizations or third-party platforms (Azure Subscriptions, for example) where Covered Models can be accessed. Customers eligible for ZDR can keep using prior Claude models with their existing settings and agreements. One limited-time exception exists: eligible customers will receive the option of ZDR with the three Fable models for their own internal business applications, as a transition to Enterprise Frontier Safeguards. Anthropic may modify or withdraw that arrangement.

**Would a different platform change the terms?**
No. The policies travel with the model to every surface that offers it, third-party clouds included.

**Does your organization use Anthropic's HIPAA-ready services under a Business Associate Agreement (BAA)?**
Access to Covered Models as Eligible Services then depends on your configuration. The Claude Help Center article "Covered Models under Anthropic's BAA" identifies which configurations qualify.